**We use an IP allowlist for our Claude Enterprise organization. Does putting the MCP tunnel behind a forward proxy affect it?**

Yes. The allowlist needs an entry for the forward proxy's egress address, meaning the address that the proxy's outbound traffic leaves from. Get that address from the team that runs the proxy. An organization with no IP allowlist can skip this.

A second permission lives on the proxy side: the forward proxy must allow the tunnel stack's connections to Anthropic. Both are prerequisites for any install, new or already running. Outbound connections that aren't to Anthropic, such as image pulls, need a separate path as well.